**What do the colons mean in something like `ant beta:sessions:events list`? Is that a typo in our runbook?**

It's valid syntax. The Anthropic CLI (`ant`), which exposes Claude API resources as shell subcommands, uses one pattern throughout:

```
ant <resource>[:<subresource>] <action> [flags]
```

A colon joins a resource to an optional subresource. In your runbook's command, `events` is a subresource of `sessions`, and the leading `beta:` marks sessions as a beta resource. After a space comes the action, `list`, and any flags go last:

```sh
ant beta:sessions:events list --session-id session_01...
```

When there is no subresource, the command is just a resource and an action. In `ant models list`, `models` is the resource and `list` is the action.